"Data access," in the readiness checkpoint of the agent playbook from Anthropic's forward deployed engineering (FDE) team, means read access to live production data, ideally with a way to snapshot it. With that access the team can build evals from snapshots of live systems rather than hand-picked historical cases, and it can reach production shadow mode sooner. "Security and compliance," another item in the same checkpoint, means the review path is identified and started early enough to run in parallel with the build, rather than at go-live.